`workspace_id` is an argument of the call that creates an end customer's user profile for Enterprise Frontier Safeguards (EFS, in beta) on Claude Models on Google Cloud (Google managed). A platform, meaning a company that serves Claude to its own end customers, passes the ID of its default Anthropic workspace there, for example `wrkspc_01JwQvzr7rXLA5AGx3HKfFUJ` in the Python SDK's `client.beta.user_profiles.create`. That workspace isn't the divider between EFS traffic and other traffic on Google Cloud. The platform's Google Cloud project does the dividing, taking the role that a workspace has on Claude Platform.